# How to order a Claude Desktop v5.11492.0 rollout in a third-party deployment

Claude Desktop v5.11492.0, released on 2026-11-12, added several managed keys for third-party (3P) deployments, which use the organization's own model provider. Each of the keys below has a step that must come before it is set.

1. **Update every device, then add `deploymentLogo`.** This key displays your organization's logo beside the organization announcement. Its value is a PNG image pasted as a base64 `data:` URI. All devices should be updated before it goes into a device profile.
2. **Update before relying on `sensitivityLabels`.** Placed on the built-in Microsoft 365 entry of `managedMcpServers`, it blocks OneDrive and SharePoint files and Outlook email carrying the Microsoft Purview labels that you list. Versions before 5.1231.0 block only files, or nothing.
3. **Check the platform for `builtinBrowserClientCertificateHosts`.** It names the sites that receive a client certificate in the built-in browser and preview panes, and `*` is the value to use behind a proxy that asks on every site. Only machine-wide device management can set it. On Linux, or when it would be a Windows policy's only key, add it after updating.
4. **List your Console organization's ID, then turn on `enforceConsoleSignInOrgList`.** The key works in a device profile only. When it is on and `forceLoginOrgUUID` is set, Claude Console sign-in is limited to listed organizations. While it is off or unset, other organizations still work and a warning is logged. The block that was announced earlier needs this key as of this version.
5. **Read the help for `remoteFileDownloads` (beta) before setting it in an MDM profile.** Devices can lose settings or WSL sessions. The key controls which files users can download from an SSH host or WSL in Code sessions. Left unset, it allows documents, images and small text files.